Members of a Claude for Government organization see a system-use notification when they sign in, and administrators have no way to change its wording. A different element, a strip that stays at the top of Claude Desktop, is under administrator control and does not appear until it is turned on. That element is the **Claude Desktop banner**, listed in the Appearance category of the admin portal's **Config** page.